A buyer at a bookstore chain began an ordinary chat with Claude, and the work then carried on in the cloud. The developer of the chain's purchasing-notes tool wants the whole story in one place and plans to stitch it together from two sources by hand.

For a chat in the unified Claude experience, the Compliance API chat endpoints (Get chat messages) are the ones to use, because they include the part that ran in the cloud. They take the same Compliance Access Key and `read:compliance_user_data` scope as the remote session endpoints, which serve Claude Enterprise organizations.

`GET /v1/compliance/apps/sessions/remote` also returns the sessions that such a chat continues in, with `product_surface` set to `cowork_remote`. An export of both chats and remote sessions therefore holds most of that work twice. The tool should keep both records, since each can contain content that the other does not.